Before a rollout on Monday, a help-desk lead named Aisha wants a checklist so that nobody is stuck halfway through hooking up the company's desktop Claude app to its AWS-billed Claude access.

Connecting Claude Desktop on 3P (Claude Desktop with a third-party inference provider) to Claude Platform on AWS has three prerequisites:

1. Every device runs Claude Desktop 19.9903.0 or later.
2. The organization has a Claude Platform on AWS workspace. Aisha should write down its ID and its region, both shown in the AWS Console under **Claude Platform on AWS > Workspaces**.
3. Outbound web identity federation is enabled for the AWS account. This is a one-time, account-level step, so it isn't repeated per laptop.

Once those are in place, the provider can be configured in the app, with MDM, with a bootstrap server, or in the Enterprise Admin Console.